**Trigger rate in Agent Skills testing**

The trigger rate of an eval query is the fraction of runs in which the agent invoked the Agent Skill under test. It is needed because results are nondeterministic: one query can trigger the skill on one run and miss it on the next. Run each query several times, with 3 as a reasonable starting point, then compare the rate with a threshold, where 0.5 is a reasonable default. Should-trigger queries pass above the threshold, and should-not-trigger queries pass below it.